Finding out which active automations are worth attention is the purpose of one command in the ActiveCampaign plugin for Claude. Its review points to stale workflows and likely drop-off, reports entered/completed counts, and offers recommendations. A user who wants this review of active automations runs the slash command that the plugin's listing calls `/automation-audit`.